# How to stop repeated auto mode denials for one destination in Claude Code

Claude Code's auto mode routes tool calls through a classifier. Out of the box, that classifier trusts only the working directory and the remotes configured for the current repo. When calls to the same destination are denied again and again, the usual explanation is that the classifier lacks context about that destination.

**1. Confirm that you trust the destination.** A package registry your team depends on is a good candidate, and so are an internal domain or a repository host that Claude needs throughout the task.

**2. Tell the classifier about it.** You have two routes:

* Add the destination to `autoMode.environment` yourself. This part of the `autoMode` settings block defines your trusted infrastructure. It is also the fix when a call to a trusted destination is denied under a broad policy name such as `[Sensitive Information Leakage]`. You can add the entry from the **Auto mode** tab of the `/permissions` dialog.
* Run `/auto-mode-setup` and let Claude Code draft the entries.

**3. Verify the result.** After either route, run this command to confirm that the change took effect:

```bash
claude auto-mode config
```

**4. Retry the call.** Ask Claude to attempt the action again so that the classifier checks it with the new entry.

**5. Consider rolling it out.** If the destination is shared, such as your company's source-control org or a team cloud bucket, an organization can deploy its `autoMode` configuration across the organization through managed settings.